A developer reading about a bug needs to know what is wrong, what sets it off, and how to fix it. Anthropic says those three points are stated in a few clear, concise sentences in the findings from Code Review, its review feature for Claude Team and Enterprise organizations. When announcing that the feature had left research preview and become generally available, Anthropic also claimed that it catches more of the bugs that matter.